To make a transcript's queue records differ from the prompt as sent, a Claude Code mod (an extension built on hooks) can use the `queue` door that version 2.1.299 added to the `session.append` hook. A mod that needs details about a skill also gets more from that release: four items, namely the frontmatter, the source, the plugin name and the file path, were added to what its `skill.prompt` hook receives.